**Decision guide: what to send Claude Code next**

Anthropic's guide on scaling agentic coding offers advice that fits particular moments in a Claude Code session. The cases below match each moment to its recommendation.

**If the task is large and not yet started,** split it into sequential prompts, each with a single, clear objective. In place of "build a complete e-commerce system," the guide suggests "Create the database schema," then "implement product catalog API," then "add shopping cart functionality."

**If you are tempted to specify everything upfront,** begin with basic functionality and refine it. The guide says that "Create a simple user login form," followed by "add input validation," then "implement password strength requirements," builds better results.

**If Claude Code has just finished an implementation step,** run the tests and review the code changes. It can help analyze results and identify issues, but it should not be allowed to move forward until the current functionality is solid.

**If the output falls short,** give specific feedback. "The error handling is too generic—add specific validation for email format and password length" guides better improvements than "fix the validation."

**If core functionality works and is tested,** add new requirements gradually. Ask for tests for the new feature first and the implementation second, which the guide says prevents scope creep and maintains code quality. Focused commands suit this, such as "write tests for user registration" and then "implement the registration logic to pass these tests," rather than one massive "build everything" request.

**If the next step builds on earlier work,** consider what Claude Code retains within a session and what needs to be re-stated, and refer to the earlier work explicitly: "Using the authentication middleware from earlier, now add role-based permissions."